# Worked example: an agent notes panel for Zoom Contact Center

A developer using the partner-built Zoom plugin for Claude (from the anthropics/knowledge-work-plugins repository) writes: "I'm building a Zoom Contact Center app that runs inside the desktop client. Agents take notes in a side panel, and I need help with engagement context."

**Matching the skill.** The message contains "zoom contact center app" and "engagement context", both of which are trigger phrases of the `build-zoom-contact-center-app` skill. Other triggers for the same skill include "zcc", "engagement status", "getengagementcontext" and "onengagementstatuschange".

**Matching the scenario.** The request corresponds to one of the skill's high-level scenarios: an agent side-panel app that stores notes per `engagementId` and survives context switching. It differs from two neighboring scenarios on that list, namely browser chat/video campaigns launched from web tags and a native mobile customer app for chat, video or scheduled callback.

**Choosing the path.** Because the app lives inside the Zoom Contact Center desktop client, the skill's routing guardrail keeps Claude on the Zoom Apps SDK path. Claude pairs `build-zoom-contact-center-app` with the `zoom-apps-sdk` skill.

**Handling state.** The skill's lifecycle pattern has an integration handle four engagement state changes, `start`, `hold`, `resume` and `end`, as well as context switching. The notes panel needs both, with its notes keyed by `engagementId`.

**Adding other skills.** For auth and in-client app identity, the skill chains with `zoom-apps-sdk` and `oauth`. If the developer later adds Contact Center REST workflows, the `rest-api` skill applies. The remaining entry on the chaining list, `cobrowse-sdk`, is for cobrowse on web voice and chat channels, which this request does not involve.